A tooling engineer wants to turn his company's long review handbook into a question asked of each pull request. He needs to know what the definition must contain and where so much text can go.

He is writing a custom classifier for Claude Approvals (public beta, Team and Enterprise plans), a question that a Claude model answers. Its `def.yml` can be up to 64 KiB and requires `version` (`1`, as a bare number), `description` (one line, up to 1,000 characters), `model`, and the question. The question goes in `prompt`, or, when it is long, in a `prompt.md` file beside `def.yml` of up to 512 KiB. The handbook suits `prompt.md`.

Four keys are optional. `outputs` maps output names to their types and values, `inputs` maps the input names that a rule can set, `tools` is a list, and `budget` takes `{ time, cost }`.